**If Claude Code's Bash sandboxing isn't real security, what's the point? And does it do anything when I'm in auto mode and not approving each command?**

Its job is catching mistakes. A command that Claude runs can inadvertently do something you didn't intend, like deleting files in the wrong folder or downloading a script from an unfamiliar website. With sandboxing on, that command can fail before it changes files outside the folder you started Claude Code in or connects to a website you haven't allowed.

The limits apply to sandboxed commands either way, whether you approve them yourself or use auto mode, the permission mode in which Claude Code can approve commands without asking you. In auto mode, though, Claude can rerun a blocked command outside the sandbox with no prompt.